**Where do OIDC token exchanges by our workloads show up?**

*Our workloads authenticate with tokens from an external identity provider. Which Compliance API event captures that?*

Filter `GET /v1/compliance/activities` on `platform_federated_authentication`. This activity type covers two situations. In the first, a federated workload identity attempted to exchange an OIDC token for Anthropic API credentials. In the second, an OAuth app attempted to authenticate using a token from its identity provider.

Because the type spans both cases, don't assume that every entry came from a workload. Also note that it records an attempt, so the type name alone doesn't tell you that credentials were issued.

```
GET /v1/compliance/activities?activity_types[]=platform_federated_authentication
```